# Troubleshooting the Claude for Government Compliance API

The Compliance API returns audit events about administrative activity in Claude for Government. The entries below cover results that look wrong and what causes them.

**Nothing older than about a month comes back.** The API holds to the most recent 30 days of activity. A lower bound set earlier, such as a `since` value from 90 days back, is treated as 30 days ago, so widening the window returns nothing older.

**A filter seems to have no effect.** Check for the square brackets. The API filters by who performed an action with `actor_ids[]` and by event type with `activity_types[]`. The forms `actor_ids` and `activity_types` are ignored. To pass several values, repeat the parameter:

```http
GET https://<claude-for-government-host>/gateway-api/v1/compliance/activities?activity_types[]=user.signed_in&activity_types[]=user.role_changed
x-api-key: <your-compliance-api-key>
```

**The request returns `414`.** The URL is longer than 8 KiB or has more than 256 query parameters. If `actor_ids[]` is the only repeated filter, keep it to 135 values or fewer in each request and spread a longer list across several requests.

**Only one organization's events appear.** The key was probably created in an organization admin portal, under **Settings > Admin API keys** with **Compliance activity feed** selected. Such a key is limited to that organization regardless of who holds it. Events from all organizations in the tenant require a key from the tenant admin portal.

**Some events have `null` in `organization_id` and `organization_uuid`.** This is expected with a tenant-level key. That key also returns activity that belongs to no single organization, such as changes to tenant-wide settings.